MITRE ATT&CK provides a standard vocabulary of attacker techniques, and most detection tools already use it. Anthropic's Zero Trust for AI agents guide recommends that security teams map their detection coverage against it. The guide's reasoning is that knowing which techniques a team can detect, and which it cannot, is more useful than holding a general goal to "improve detection."